Ben manages a photo archive and notices that his client shows only the first part of the collection exposed by a Model Context Protocol (MCP) server. The reply ends with a cryptic string, and he has started decoding it in the hope of computing a page number:

```json
"nextCursor": "eyJwYWdlIjogM30="
```

In the MCP 2026-07-28 schema, `nextCursor` is an optional field of the `resources/list` result. It represents the pagination position after the last returned result, and when it is present there may be more results available. That explains the short list: his client treated one page as the whole collection.

The token is opaque, so Ben should keep it exactly as received and drop the decoding. Its presence is also no promise. The wording is "may", so his code shouldn't assume that further resources certainly exist.